A new integration that needs cost or usage reports for a Claude Enterprise organization should be built on the Usage and Cost Analytics API. Existing code that calls the older reports under `/v1/organizations/analytics/` is still supported. Within the Claude Enterprise Analytics API, only four endpoints are legacy: `usage_report`, `cost_report`, `user_usage_report` and `user_cost_report`.